**How to pull a working lead list from Zoho CRM in the Small Business plugin**

Anthropic's Small Business plugin, published in the anthropics/knowledge-work-plugins repository, gives its skills shared CRM rules in `small-business/shared/crm-of-record.md`. The "CRM of record" is the single connected CRM that a skill reads for leads and pipeline totals. When that CRM is Zoho, a skill building a list of leads to call works through these steps.

1. Confirm the organization. Zoho's `getOrganization` returns the company name, and if it does not match the business being served, the skill stops and says so.
2. Read the `Leads` module. Zoho keeps leads in their own module rather than as a stage on a contact. Leads whose `Lead_Status` is `Not Qualified` or `Junk Lead` are excluded.
3. Leave converted leads out. Converting a lead in Zoho produces a Contact, an Account and a Deal, and the original lead drops out of the open pool. The skill passes `converted=false`, which is the default. Otherwise, a customer whose deal already closed as won shows up again as someone to call.
4. Check whether recency data exists. `Last_Activity_Time` can be null on every open lead. In that case the skill reports that the signals are empty instead of presenting the order as a ranking, and it leans on a cross-check against the mailbox.
5. Get mail and availability from the right place. Email context and open time slots come from Gmail and Calendar. A skill that needs either one needs those connectors whichever CRM is connected.